A logistics team is planning capacity for a shipment tracker. Claude will write one script that checks 40 parcels through the team's tracking tool, and the developer's spreadsheet counts that whole batch as a single call against the account's limits.

That estimate is too low. The feature involved is programmatic tool calling on the Claude API, in which Claude calls tools from code inside a code execution container, using tool version `code_execution_20260120` or later. These calls fall under the same rate limits as regular tool calls, and every call issued from code execution is counted separately. A loop over 40 parcels therefore contributes 40 tool calls toward the limits, although they all originate in one code execution. The spreadsheet should budget by the number of calls that the script makes, with no discount for grouping them.